**Redocly plugin for Claude**

Redocly is a plugin listed in the Claude marketplace on claude.com. Its listing describes its job as "Write, lint and document APIs with Redocly." The plugin supplies two kinds of help. The first is a set of skills, each described by the tasks it is meant for, covering Redocly CLI, lint rules and Redocly docs projects. The second is live search across the Redocly documentation, which runs through the Redocly MCP server.